"Do not think or reason. Reply at once." A museum's gallery guide app carries that sentence in its system prompt, added long ago to keep answers quick. The team runs Claude Sonnet 5.5 with `thinking: {"type": "between_tools"}`, and visitors now sometimes see angle-bracket markup mixed into descriptions of paintings. One engineer proposes a regular expression to strip it out.

The first thing to change is the prompt. With `between_tools` on Claude Sonnet 5.5, instructions that tell the model not to think make it more likely to write internal XML tags in its visible output. The team should remove every such instruction.

The `between_tools` setting is itself the way to run this model without up-front thinking, and it is the lowest thinking setting on Claude Sonnet 5.5. It is accepted at `high` effort or below.